A version bump broke partway for an e-sports tournament organizer's bracket tools, and a teammate proposes tearing the release out. For a Claude Enterprise MCP tunnel on Helm, a failed upgrade is fixed by leaving the release installed and repeating the same `helm upgrade`.

Uninstalling belongs to a different case, a first install that failed. Check the history:

```bash
helm history mcp-tunnel -n mcp-tunnel
```

When the only entry is a failed revision 1, remove the release and install the chart again:

```bash
helm uninstall mcp-tunnel -n mcp-tunnel
```

That command keeps the `mcp-tunnel` Secret, which can hold a certificate authority (CA) already on the tunnel and must be preserved. Substitute your install name if it differs. A research preview tunnel needs release 3.0.0 or later for these steps.